**Q: We keep our books in Xero. I assume the tax-season-organizer skill in Anthropic's small-business plugin is really built for QuickBooks and treats Xero as second choice?**

That assumption is mistaken. The skill's Connector Query Guide says ledgers are peers and points to the plugin's `shared/connector-neutrality.md` file for that rule. Its instruction to Claude is to "use whichever is connected." Xero and QuickBooks each get their own directions for quarterly mode (profit and loss) and for year-end mode (contractor payments for 1099s). With Xero connected, Claude captures the same three quarterly figures as on the QuickBooks path: total income, total expenses and net profit. Year-end Xero data then goes through the same aggregation, threshold and W-9 logic as data from any other connector.